The `usage` object in a Claude Messages API response includes two prompt caching fields, `cache_creation_input_tokens` and `cache_read_input_tokens`. They are the means of verifying cache hits for a request that uses `cache_control`. With the JSON response of a cURL call captured in a shell variable named `response`, `jq` extracts them:

```bash
echo "$response" | jq -r '.usage.cache_creation_input_tokens'
echo "$response" | jq -r '.usage.cache_read_input_tokens'
```